**Filing an MCP bug or feature request for Claude.ai**

A user who hits a bug with a Model Context Protocol (MCP) server or integration in Claude.ai has a designated place to report it. Ideas for new features and suggested improvements go to that place as well. Both belong in Issues on the GitHub repository titled "Claude.ai MCP Integration", which is named anthropics/claude-ai-mcp.